**I always install with `--no-install-recommends` to keep my system lean. Now Cowork in the Claude desktop app says "Cowork requires QEMU". What did I skip?**

You skipped the QEMU and UEFI firmware packages that Cowork, the app's feature for longer agentic work, needs for its virtual machine on Linux (beta). They are recommended packages of `claude-desktop`, so a plain `apt install claude-desktop` pulls them in by default. The `--no-install-recommends` flag leaves them out, and a minimal system image that skips recommended packages ends up in the same state. Along with "Cowork requires QEMU", Cowork shows the `apt install` command to run. Run that command, then restart the app, since it checks Cowork's requirements only at launch.